An engineer builds a documentation-fixing agent on the Claude Agent SDK with Claude Opus 5 and writes her own system prompt. Her agent launches subagents (helper agents) for small edits, and she had assumed Claude Code already told the model when to hold back.

That holds in just one setup. On Claude Opus 5, Claude Code adds a delegation instruction of its own only when the `claude_code` system prompt preset is used. With a custom system prompt, or with the system prompt omitted, the developer supplies the instruction. She can add this:

```text
Delegate to a subagent only for large tasks that are genuinely independent and parallelizable, such as a wide multi-file investigation. Do not delegate work you can finish yourself in a handful of tool calls, and do not use subagents to verify or double-check your own work. If one subagent can complete the task, use one rather than several, and keep spawn counts low.
```